**My Managed Agents session went idle, I listed its files right away, and the report the agent wrote wasn't there. Did it get lost?**

It may simply not be listed yet. Output files from a Managed Agents session (beta) can take a few seconds to show up in the listing after the session goes idle. Treat a missing file as a reason to retry. In the Anthropic Go SDK, that means waiting briefly and running the listing again:

```go
files := client.Beta.Files.ListAutoPaging(ctx, anthropic.BetaFileListParams{
    ScopeID: anthropic.String(session.ID),
    Betas:   []anthropic.AnthropicBeta{anthropic.AnthropicBetaManagedAgents2026_04_01},
})
```

Iterate with `files.Next()` and `files.Current()`, check `files.Err()`, and look for the file you expect. A single listing taken at the moment of idle isn't enough to conclude that an output is absent.